**Availability of memory stores on self-hosted environments**

To attach memory stores to agent sessions that run in sandboxes you host, use Claude Managed Agents on the Claude API. No model has this capability outside beta: the beta status covers all of them. Beta headers give access to features before they become part of the standard API, and the one this feature requires is `managed-agents-2026-04-01`.